Marisol, a wedding florist, keeps her supplier notes and event plans in Claude on her iPhone. One morning her assistant's copy of the app looks different from hers. She wonders whether her saved work will survive when the change reaches her phone, and whether she will end up on a different plan.

What she saw is a refreshed look for Claude's mobile apps. It is rolling out gradually, starting with Claude for iOS, so two people can see different designs during the rollout. Her work is unaffected, because chats, projects, and plan stay the same. Marisol's conversations about flower orders and her projects for each wedding carry over, and she remains on the plan she already has. To get the new look, she needs iOS 26 or later and an up-to-date Claude app.